When every call to the Claude API carries a different document and only a small shared preamble, most of the input has never been sent before, and prompt caching cannot serve it. Batch workloads whose requests run concurrently can also miss the cache as an artifact of that concurrency. Both patterns keep `cache_read_input_tokens` small relative to `input_tokens`, and no change corrects either one. They are excluded from the category of cache-breakers, the mid-task changes that restart a cache that would otherwise have been read.